`IZoomVideoSDKDelegate` is the event interface of the Zoom Video SDK for Linux. An application derives its own class from it, overrides the callbacks and registers an instance on the SDK object with `addListener`. The Zoom plugin's video-sdk/linux skill shows callbacks including `onSessionJoin()`, `onSessionLeave()`, `onUserJoin` and `onError`, which receives a `ZoomVideoSDKErrors errorCode` and an `int detailErrorCode`. The excerpt below shows only some overrides; every pure virtual method must be implemented.

```cpp
class MyDelegate : public IZoomVideoSDKDelegate {
public:
    virtual void onSessionLeave() override {
        printf("Left session\n");
    }
    
    virtual void onError(ZoomVideoSDKErrors errorCode, int detailErrorCode) override {
        printf("Error: %d, Detail: %d\n", errorCode, detailErrorCode);
    }
};

video_sdk_obj->addListener(new MyDelegate());
```